**Account team check for cloud platforms**

Your account team is the place to learn which requirements apply to a non-promptable Enterprise Frontier Safeguards (EFS) offering on a cloud platform. Ask before you create any user profiles for the offering. Claude Platform on AWS is included among cloud platforms here, so the same step applies to a non-promptable offering that runs there.